**Q: After our key is active on Claude Enterprise, could server logs or retained records still hold anything it doesn't encrypt?**

Yes. Some searches send the typed terms in the request URL, so those terms might be recorded in logs outside your customer-managed encryption key (CMEK). This includes search boxes that look up items such as projects, artifacts, or members by name, on the web and in the apps. It also includes chat search in Claude for iOS earlier than 1.260916 and Claude for Android earlier than 1.261123; updating those apps keeps chat search terms out of the URL.

Separately, Anthropic can preserve specific records in three narrow cases, and those preserved records are encrypted with Anthropic's key.